# How to record timing for a skill-creator run

The skill-creator skill, part of Anthropic's claude-plugins-official GitHub repository, keeps wall clock timing for each run in a file named `timing.json`. Two of its values exist only briefly, so the order of steps matters.

1. Wait for the subagent task to complete. The task notification that arrives at that point includes `total_tokens` and `duration_ms`.
2. Save both numbers immediately. According to the skill's schemas reference (`references/schemas.md`), they are not persisted anywhere else and cannot be recovered after the fact.
3. Write the file to `<run-dir>/timing.json`, where `<run-dir>` stands for the directory of that run.
4. Fill in the remaining fields: `total_duration_seconds`, then a start time, an end time and a duration for the executor agent and the same three for the grader agent.

The schema's example shows all nine fields:

```json
{
  "total_tokens": 84852,
  "duration_ms": 23332,
  "total_duration_seconds": 23.3,
  "executor_start": "2026-01-15T10:30:00Z",
  "executor_end": "2026-01-15T10:32:45Z",
  "executor_duration_seconds": 165.0,
  "grader_start": "2026-01-15T10:32:46Z",
  "grader_end": "2026-01-15T10:33:12Z",
  "grader_duration_seconds": 26.0
}
```

Time and token figures also appear in `benchmark.json`, the output of skill-creator's Benchmark mode, but under other names. Each run in that file has a nested object called `result`, which holds `time_seconds` and `tokens` alongside `pass_rate`, `passed`, `total` and `errors`. The schema's example of `result` additionally shows `failed` and `tool_calls`. The names `total_tokens` and `duration_ms` belong to `timing.json`, while `tokens` and `time_seconds` belong to a benchmark run's `result`.